Printing an answer piece by piece and then reporting why it stopped takes two branches in a Python SDK loop. The setting is a Claude API stream with server-side fallback, a beta (`server-side-fallback-2026-07-01`) in which another model retries a refused request.

```python
for event in stream:
    if event.type == "content_block_delta" and event.delta.type == "text_delta":
        print(event.delta.text, end="", flush=True)
    elif event.type == "message_delta":
        print(f"\n{event.delta.stop_reason}")
```

Visible text comes from `text_delta` deltas inside `content_block_delta` events. The reason for stopping is `event.delta.stop_reason` on `message_delta`, where a program that tracks the answering model can print its name as well.